Giving a sandboxed command access to `/var/run/docker.sock` is effectively the same as giving it the whole host, since the Docker API bypasses sandbox isolation. Keep socket permissions to the strict minimum and understand what each one exposes. In the Python Agent SDK, macOS users name individual socket paths in `allowUnixSockets`, a list of strings that is empty by default. The broader boolean, which permits all Unix sockets plus `AF_VSOCK` VM sockets on Linux, is `allowAllUnixSockets`, and it defaults to `False`. Both keys live in `SandboxNetworkConfig`.

```python
network = {
    "allowUnixSockets": [],        # default
    "allowAllUnixSockets": False,  # default
}
```